A 30% increase in user satisfaction, a 20% increase in free-to-paid conversions and lower costs are the three results that Anthropic's customer story credits to Claude at one presentation company. The model that the company tested against its earlier solution was Claude 3 Haiku. That company is Gamma, an Anthropic customer whose AI-powered platform generates presentations, and whose team had worried about quality and cost as usage grew after a viral launch in March 2023.